**`CLAUDE_CODE_DISABLE_ATTACHMENTS`**

`CLAUDE_CODE_DISABLE_ATTACHMENTS` became restricted by location in Claude Code 2.1.290, released October 5, 2026. After that change, a repository's `.claude/settings.json` or `.claude/settings.local.json` could no longer set it. Three other places kept the ability to set it: the shell, user settings, and managed settings. A value that lived in either repository file has to move to one of those three.